**C# backend. A status event for Enterprise Frontier Safeguards lands on our endpoint. What are the next steps to get the real status?**

Do a lookup, because the `user_profile.program_status_updated` event holds no status at all. It only identifies which of your customers to check on Claude Platform.

1. Take the value of `data.user_profile_id` from the event body. It names the customer's user profile.
2. Retrieve that profile by its ID.
3. Read the Enterprise Frontier Safeguards (EFS) object on the result. In JSON it is `programs.efs`, and in C#, as in Go, it is `Programs.Efs`.

For an event whose `data.user_profile_id` is `uprof_011CZkZCu8hGbp5mYRQgUmz9`, the request is:

```
GET /v1/user_profiles/uprof_011CZkZCu8hGbp5mYRQgUmz9
```

The retrieved object gives you the overall `status` and the status of each entry in `features`.